**Troubleshooting a plugin's MCP server that doesn't load on the SSH host**

When an MCP server delivered in a plugin fails to load on the host during a Claude Desktop SSH remote session, three host-side causes are worth checking. The organization may be starting Claude Code on the host itself. The host's Claude Code managed settings may contain `allowedMcpServers`, `deniedMcpServers`, or `disableSideloadFlags`. Or the host may have a `managed-mcp.json` file.